**Correcting Claude's routing in a project**

Routing in Claude Code Projects is Claude's choice of where each message goes: an answer in the conversation, a new thread, or an existing thread (a thread being the session that works on a task). You can correct that choice by saying so. For example, ask Claude to reuse an existing thread for follow-ups, or to answer in place instead of starting a thread. Projects are in public beta on Pro, Max, Ultra, Team, and Enterprise plans.